**Q: `OAuth token unavailable` vs. `JWT refresh failed: no OAuth token` in Claude Code Remote Control. Meaning?**

Both point to a missing saved login token, as opposed to one that claude.ai refused. Remote Control needs that token to renew the short-lived credential of its connection.

```text
Remote Control disconnected — OAuth token unavailable — run /login to restore Remote Control
Remote Control disconnected — JWT refresh failed: no OAuth token — run /login
```

`OAuth token unavailable` tells you that Claude Code held no saved login token at the point when the connection's credential came due for renewal. `JWT refresh failed: no OAuth token` tells you that Claude Code looked for a saved login token to renew with and found none. Sign in with `/login`; after the second message, also run `/remote-control`.